A knitting-pattern marketplace organizes its design agent's saved notes by garment, then yarn weight, then pattern. Hoping to see two levels at once, the developer sends `depth=2` when listing them and receives a `400` error.

The notes are in a Claude Managed Agents memory store, a beta collection of path-addressed text documents that persists across sessions. When listing memories, `depth` sets how far below `path_prefix` the list reaches, and it offers just two behaviours. Passing `1` returns only the immediate children. Passing `0`, or omitting the parameter, returns the entire subtree. Every other value is rejected with `400`.

For a single level in Python:

```python
page = client.beta.memory_stores.memories.list(
    store.id,
    path_prefix="/sweaters/",
    depth=1,
)
```

Dropping the `depth` line lists everything under `/sweaters/`.